**Torn between Claude Fable 5.2 and Claude Opus 5.6 for an agent whose tools take minutes. Would either one reach more platforms?**

Neither has an edge, because the two models share the same availability for async tools, which let Claude continue while a slow tool call on the Messages API stays open. Both Claude Fable 5.2 and Claude Opus 5.6 are supported on:

- the Claude API
- Claude Models on Google Cloud (Anthropic managed and Google managed)
- Microsoft Foundry (hosted on Anthropic)
- Claude Platform on AWS
- Amazon Bedrock (bedrock-runtime), through InvokeModel only, not Converse, and not in AWS GovCloud

They share the same gaps too. Neither model is listed for Amazon Bedrock or for Microsoft Foundry (hosted on Azure).